**Q: Can I run several Claude Code cloud tasks at once, or must each finish before the next?**

You can run them in parallel. Every `claude --cloud` command creates its own cloud session, and each session runs independently of the others:

```bash
claude --cloud "Fix the flaky test in auth.spec.ts"
claude --cloud "Update the API documentation"
claude --cloud "Refactor the logger to use structured output"
```

Those three commands give you three separate sessions. When one completes, you have two ways to pick up the result. You can create a pull request from claude.ai/code, or teleport the session, which means pulling it into your terminal so that you can continue working on it locally.